**`/composite/tree` and `/composite/graph` in Salesforce**

`POST /composite/tree/{type}` creates a record together with its nested children in one call. It accepts up to 200 total records and 5 levels of depth, and its body uses `records[]` with `attributes.referenceId` and nested relationship arrays. `POST /composite/graph` runs multiple composite graphs in one call, and each graph is its own transaction. Both are among the Composite endpoints in the API reference of the `salesforce-api` skill in Anthropic's claude-tag-plugins repository.

```
POST /composite/tree/{type}
POST /composite/graph
```